Leila, a data analyst at a logistics firm, opens a long-running Claude session and notices that the conversation begins in the middle. A single empty message sits at the top where she expected many early turns, and she suspects that her script skipped a page.

No page was skipped. The Compliance API's local session messages endpoint (`GET /v1/compliance/apps/sessions/local/{local_session_id}/messages`) enforces retention when data is read, so turns at or before the child organization's retention boundary are never returned. A session that straddles the boundary carries one leading placeholder in their place. Its `provenance.type` is `content_unavailable`, its `content` is empty, and its `reason` is `retention_elapsed`, meaning the content lies past the organization's retention boundary.

That one placeholder stands in for every pre-boundary turn. Leila should therefore label it as "earlier turns past retention" and avoid counting it as one ordinary conversation turn.